**Q: We're a small team thinking of moving our bug-fixing agent from Claude Opus 5.5 to Claude Sonnet 5.5, leaving defaults alone. Roughly what would we give up, and what would we save?**

Anthropic's internal agentic-coding benchmark, 370 repository tasks graded by the repositories' own tests, puts the trade at about 9 points for about two fifths of the cost. Claude Sonnet 5.5 alone, at its default `high` effort, scored 77.8% for $0.33 USD per attempt on September 24, 2026. Claude Opus 5.5 alone at its own default, `medium`, solved 86.6% for $0.84 per attempt. Note that the two defaults are different effort levels. The Claude Sonnet 5.5 figure comes from one attempt per task, with 369 of 370 tasks scored after a setup-check failure.